A new hire at a wedding-seating planner has just been given admin rights in the Claude Console, and the senior developer is nervous. He sketches a small watchdog job that would alert him if anyone accidentally stopped the records that show when Anthropic staff view the product's Claude Messages API content.

Those records come from Access Transparency, a Claude Platform feature for eligible customers that writes an `anthropic_access` activity to the Compliance API Activity Feed for each human view of covered content. The customer has no off switch for it. Access Transparency can't be turned off in the Claude Console, and it can't be turned off through the API either.

The watchdog therefore has no such setting to monitor: neither a stray click by the new admin nor an API call from a script can disable Access Transparency.